**Claude Code on Amazon Bedrock: how do I restrict models and cap effort?**

Use managed settings, the organization policy that overrides developers' local Claude Code configuration. The model controls in Claude Enterprise admin settings don't reach Bedrock sessions. The same holds for Google Cloud's Agent Platform, Microsoft Foundry, and Claude Platform on AWS.

Each admin control has a managed settings counterpart on those four providers:

- To restrict models, set `availableModels`, which filters the models shown in the picker.
- To choose a default, set `model`.
- To cap effort, set `maxEffortLevel`, which can apply to every model or per model.

Adding `enforceAvailableModels` alongside `availableModels` also constrains the auto-selected default model.